With the HealthEx connector, which links Claude to a user's personal health records, Claude pulls only the data it needs to answer the specific health-related question asked. The full health record isn't accessed unless it is relevant to that question. HealthEx is available to Claude Pro, Max, and Ultra users in the United States.